# Glossary: Terms for Append-Only Conversations on the Claude API

**Preserved thinking.** A check on models such as Claude Fable 5.2 and Claude Haiku 5.5. A `thinking` block stays valid only while the `system` prompt, the `tools` and the messages before it come back unchanged.

**Mid-conversation system message.** A message with `role: "system"` appended to the transcript. It has the authority of the system prompt and becomes part of the record against which later thinking blocks are checked, so it changes instructions without invalidating anything. The plain form needs no beta on Claude Fable 5.2. Only `clear_at` and the tool-change blocks do.

**Deferred tool.** A tool marked `defer_loading: true`. Until something references it, it lies outside the compared prefix, which makes it safe to append to `tools` in a running conversation. A regular tool must never be appended.

**`tool_addition`.** The block that announces an appended deferred tool. It is sent in an appended system message under the beta `mid-conversation-tool-changes-2026-07-01`.

**`tool_removal`.** The block that withdraws a tool, sent the same way under the same beta. The definition remains in `tools` even when its provider is gone, and a later call gets an ordinary "not available" error.

**Small fixed set.** A tool list that is built in full before the first request, with `defer_loading: true` on tools that may not be ready, then stored as sent and replayed. Deferring every tool can get a 400, so at least one is non-deferred from the first request. When the tool search tool is in the request, unavailable tools stay out of `tools` instead.

**Deliberate boundary.** A point where the system prompt is rendered afresh: a new conversation, a reset invoked by the user, or a post-compaction request that sends no thinking blocks. Log each one so the resulting diff isn't taken for a bug.